**`tunnel_id` in `anthropic_beta_tunnel`**

`tunnel_id` is the single required argument of the `anthropic_beta_tunnel` data source in the Anthropic Terraform provider. It is a String holding the ID of an MCP tunnel, written in the form `tnl_...`. An MCP tunnel lets Anthropic reach MCP servers inside a private network. The data source also has a read-only String attribute, `id`, which contains the tunnel's ID in the same form.

```hcl
data "anthropic_beta_tunnel" "example" {
  tunnel_id = "tnl_..."
}
```